**What's the procedure for handling overlap when several Claude API cost levers target the same spend?**

Work in three passes:

1. Compute each lever's savings ceiling (its upper bound) unconditionally, as if no other lever existed.
2. Rank the levers by those ceilings.
3. Go down the list and reduce each ceiling by its overlap with the levers ranked above it.

As an illustration, suppose removing reference material has a ceiling of 30% of the bill and prompt caching has 20%, of which 12 points come from that same material. Removal ranks first and keeps 30%, while caching deflates to 8%. Done this way, the shortlist can never add up to more than the bill.